A Claude Code launch can report a session as backgrounded even though that session dies at once. If the output includes a `no agent named` warning, the requested agent matched none of your defined subagents, and the session ends right away with `--agent '<name>' not found`. With a valid name, your subagent runs as the main agent of the background session, which is managed in the research-preview agent view. For a subagent called `code-reviewer`:

```bash
claude --agent code-reviewer --bg "address review comments on PR 1234"
```

The combination that sets this up is `--agent` plus `--bg`.